**Why an upload in Claude's browser tool targets a reference, not a coordinate**

Setting files on a form field requires knowing exactly which element receives them. For that reason the upload member of the browser use tool (`browser_toolset_20260801` on the Claude API) takes only a reference such as `ref_12` as its `target`. It fills the `<input type="file">` directly, avoiding the less reliable route through a native file chooser, and names files with `paths`, `document_ids`, or the two together. The member is `file_upload`, which is off until enabled. Its input looks like:

```json
{"target": {"type": "ref", "ref": "ref_12"}, "paths": ["/home/user/uploads/summary.pdf"], "tab_id": "tab-2"}
```